**Transcribing one short file with an immediate response**

If there is a single short file and the result is needed right away, the request to send to Zoom AI Services Scribe is:

```text
POST /aiservices/scribe/transcribe
```

The partner-built Zoom plugin for Claude, found in the anthropics/knowledge-work-plugins repository on GitHub, ties this endpoint to those two conditions in its Scribe Transcription Pipeline use case. The name it gives this variant is fast mode.